A report that should show labels under the names that Microsoft Purview displays needs a lookup from GUID to display name. Build it by listing your organization's labels in Microsoft Purview, then match on the `label_id` that the Compliance API returns for each label on an uploaded file. The name embedded in the file is not a reliable substitute, since the two names may not match. That embedded name is the `label_name` field, part of the Claude Enterprise beta for sensitivity labels.